The Python `mcp` package, starting at version 2.0, and the C# `ModelContextProtocol` package both send OpenTelemetry trace context to the MCP server in `_meta`. During an MCP tool call made by the Anthropic SDK, the current span is the SDK's tool span. A server that reads the context from `_meta` can therefore attach its own spans to your trace beneath that tool span. The MCP SDKs for TypeScript, Go, Java, Ruby, and PHP don't send the context on their own.